Ending a person's OAuth tokens in several Claude Enterprise organizations takes one call per organization. Each call authenticates with the key of the organization concerned, while the user `id` in the path never changes, because it is identical everywhere. One category stays out of reach however many calls you make: tokens issued to the account itself, with no organization attached. The call to repeat is the beta Admin API sign-out request, `POST /v1/organizations/users/{user_id}/sign_out`.